No account is required, and the default is to work locally. Test runs in a real browser through Kane CLI are available as an option, but they remain switched off until the user gives permission. These are the terms that the Claude marketplace listing states for Kane CLI Agent Tests, a plugin of testing skills for coding agents.